At a ferry operator, a timetable agent hands rebooking work to a helper agent. The developer needs the login server to tell the two apart, and she can't find a setting that reads the agent's identity from the credential.

No such setting applies, because Keycloak doesn't check `agent_id` in the workload authorization grants that a self-hosted Claude Managed Agents deployment signs. Instead, each agent and each subagent gets its own user in the Keycloak realm.

She adds one user for the timetable agent and another for its subagent, neither in any group. For each user, she opens the **Identity provider links** tab and links the identity provider that represents the deployment. **Username** takes the agent ID, and **User ID** takes the grant's `sub` value for that agent.